**What a successful flagged-message lookup returns**

A 200 reply from the Claude API's beta Get Review Item endpoint answers several questions at the top level. Who sent it is in `actor`, when Anthropic received the call is in `created_at`, and the reading deadline is in `content_expires_at`, though access can end earlier. The message itself sits in `details`, and `read_reason` says why it is readable. Four IDs complete the object: `item_id`, `organization_id`, `user_profile_id` and `workspace_id`. The whole object is labeled with this field:

```json
"type": "compliance_review_item"
```